A team that wants to stay on a Claude Opus 4-series model on the Claude API can rank its options by date. The furthest is not sooner than May 28, 2027, for `claude-opus-4-8`. Next come not sooner than April 16, 2027 for `claude-opus-4-7` and not sooner than February 5, 2027 for `claude-opus-4-6`. These three dates are tentative, and the three models are Active, meaning fully supported. The nearest date, January 22, 2027, belongs to a model that still works but has not been recommended since its deprecation on November 23, 2026: `claude-opus-4-5-20251101`.